Client credentials held by an MCP (Model Context Protocol) client have to stay tied to the one authorization server that issued them. This is a MUST in protocol revision `2026-07-28` for two kinds of credentials: those that were pre-registered, and those kept after Dynamic Client Registration, a mechanism that revision deprecates. The key for the link is the authorization server's `issuer` identifier, and the rule goes by the name authorization server binding.